**Q: Where would an agent using Saga record why a choice was made? I see both comments and notes mentioned.**

Both can hold that, in different forms. Saga — Project Tracker for AI Agents, a plugin in the Claude marketplace, offers comments as threaded discussions on tasks, meant to leave a decision trail. The comment tools are `comment_add` and `comment_list`. Saga also has a notes system, which covers decisions, context, meeting notes and blockers; its tools include `note_save` and `note_list`. A discussion about how to handle one particular task fits in that task's comment thread, while a meeting note or a blocker is among the things the notes system is there to hold.